With no Kubernetes or Docker on her lab machine, a robotics engineer keeps the team's Claude Code session host alive with a shell loop that relaunches it immediately. When a setting is wrong, the loop spins nonstop.

A shell loop or custom supervisor for a runner in a Claude Code self-hosted environment (public beta on Team and Enterprise plans) should use a wait that grows:

* Start with a wait of five seconds.
* After each run that ended within a minute, double the wait for the next restart, up to five minutes.
* After a run that lasted a minute or more, go back to five seconds.

The rule depends on run length because the runner's exit code doesn't separate configuration errors from failures that can clear by themselves. Her loop must not restart an on-demand runner, whose work order is single-use.